# Worked example: finishing the Building blocks code-along with step 6

An attendee at a Code with Claude workshop reaches the last of the six programs in Building blocks, the code-along in Anthropic's `cwc-workshops` repository. Step 6 demonstrates the memory tool and context editing:

```bash
python 06_memory.py
```

The memory tool is client-side: Claude asks to `view` and `create` files under `/memories`, and the attendee's code decides where they land. In this program they land in `./sutro_memories/`, named after Sutro, the made-up robotaxi company in the code-along's story. Context editing drops old tool results server-side once a conversation gets long.

The first attempt, made over shared wifi, is rate limited. The attendee follows the README, waits ten seconds and runs the file again.

This time it runs. Session 1 is the Saturday debrief, and session 2, set a week later in a brand-new conversation, reads what session 1 wrote. The attendee looks inside `./sutro_memories/`, then edits `NEXT_WEEK` to ask what Claude remembers from last Saturday and reruns the script. The directory from the earlier run has been replaced. Nothing is broken: `06_memory.py` wipes and recreates `./sutro_memories/` on every run, on purpose.

With the sixth program finished, the attendee turns to the README's suggestions for further study. It says everything sits on the same API, rates each topic as worth twenty minutes, and points to the tool use docs as the starting place. The topics are:

- search results as content blocks, with citations back
- structured outputs
- Agent Skills in the API
- the MCP connector
- prompt caching
- Message Batches
- the Claude Agent SDK